An application built on `claude-opus-4-8` can resume stopped turns, and so can one on `claude-opus-5`, `claude-opus-5-5` or `claude-opus-5-6`. Sonnet users have three options: `claude-sonnet-5`, `claude-sonnet-5-5` and `claude-sonnet-5-6`. For Haiku the single option is `claude-haiku-5-5`. The remaining six are `claude-mythos-5`, `claude-mythos-5-1`, `claude-mythos-5-2`, `claude-fable-5`, `claude-fable-5-1` and `claude-fable-5-2`. These fourteen Claude models make up the supported set for the beta feature Resumable Messages.